**How much work is the upgrade to Claude Sonnet 5.6?**

How many changes an upgrade takes depends on the model that the code calls today. A team on Claude Sonnet 5.5 has the least to do, while teams on Claude Sonnet 5, 4.6, 4.5, or 4, or on Claude Haiku 5.5 or 4.5, have longer lists. Whichever model they start from, their last task is a test in a development environment ahead of the production switch. These seven per-model lists make up the migration checklist for Claude Sonnet 5.6, which is written for Messages API code.